A developer preparing to use Claude through Microsoft Foundry from Python does not have to look for a bracketed pip extra. This differs from Claude Platform on AWS, for example, which is installed with `pip install "anthropic[aws]"`. Foundry support ships inside the standard install of the Anthropic Python SDK, so `pip install anthropic` provides it through the base `anthropic` package.